Hobbyists using a 3D printing troubleshooting chat notice that replies arrive later and later, even when their newest message is just "thanks, what next?" The developer's logs show request bodies swelling with each turn. The chat embeds every photo of a failed print as a base64 string in an `image` block.

The cause lies in how multi-turn conversations and agentic workflows work on the Claude API: each request resends the full conversation history. A base64-encoded photo from the first turn is therefore transmitted in full on the second turn, the third, and every later one. As the conversation lengthens, request size and latency can rise significantly.

Uploading each photo to the Files API and referencing it with `{"type": "file", "file_id": ...}` keeps payloads small. That remedy does not apply on Amazon Bedrock or Claude Models on Google Cloud (Google managed), which accept base64 sources only.